**Approvals as a safeguard under async tools**

An approval is the client's confirmation of a tool call that waits on it. In Claude Managed Agents (beta) with async tools, which let the agent work while calls are open, a missing approval holds that one call and leaves the agent's other work running. Anyone who counts on an approval to hold back an action should weigh this risk. The client also needs full coverage: a handler for each custom tool that the agent has, and one for every call that can need confirmation.